**From the problem to the pattern**

Complex work is a strong candidate for multiagent coordination in Claude Managed Agents (beta) if it crosses a variety of surfaces or consists of multiple well-scoped tasks behind an overall goal. Separate files to analyze or several sources to search can proceed simultaneously and be synthesized afterward, which is parallelization. Security or documentation work can go to an agent with a domain-focused prompt and tools, avoiding one agent loaded with everything, which is specialization. A few complex subtasks can be referred to a more capable agent or model, which is escalation.